The namespace `Anthropic\Beta\Agents` in the Anthropic PHP SDK supplies the classes that build a toolset for a Claude Managed Agents agent. It contains the toolset class itself, the class for its default configuration, the `auto` permission policy object and the config classes for `web_fetch` and `web_search`. Each is imported with its own `use` line. These imports go with code written for SDK 1.0.0+.

```php
use Anthropic\Beta\Agents\BetaManagedAgentsAgentToolset20260401Params;
use Anthropic\Beta\Agents\BetaManagedAgentsAgentToolsetDefaultConfigParams;
use Anthropic\Beta\Agents\BetaManagedAgentsAutoPolicy;
use Anthropic\Beta\Agents\BetaManagedAgentsWebFetchToolConfigParams;
use Anthropic\Beta\Agents\BetaManagedAgentsWebSearchToolConfigParams;
```